**Q: I have an idea for a small game but I've never shipped one. Is there a Claude plugin that can turn a description into something my friends can actually play?**

The Claude marketplace lists a plugin called Godot Game Design that is aimed at this. Its listing says that you describe a game and get it finished in Godot, the tool that the plugin builds games with. Three forms of finished game are named: a Windows program, an Android app or a web page. The listing's own wording is: "Describe a game and get it finished in Godot: a Windows program, an Android app or a web page you can send to friends."